**`resumption` and `server_timeout_minutes` in the Anthropic C# SDK**

`resumption` is a beta option for the Claude API that continues a response that stopped at a limit. The Anthropic C# SDK added support for it in version 13.25.0, released on 2026-12-22. Using it takes two steps: send the `resumption-2026-10-08` beta and enable `resumption`. Its companion setting, `server_timeout_minutes`, determines how long the server works on a request. Version 13.25.0 also shipped `BetaAutoResumeHandler`, a helper that resumes turns that stop early, and it gave threads a way to resume a turn from its token.